To link a Slack workspace to a Claude organization on a Team or Enterprise plan, someone has to obtain a pairing code from Slack, and that person must be a Slack workspace admin or a Grid org admin. A non-admin who tries is told who to ask. The admin opens any channel, adds Claude with `/invite @Claude`, and posts a fresh message holding nothing except `@Claude connect`. The Claude Tag pairing code comes back in a reply that nobody else in the channel can see.